**Debugging a Python tool runner and I can't tell what's being sent to Claude. Any environment variable for that?**

Set `ANTHROPIC_LOG`. It turns on the SDK's own logging, and that output includes request and response detail for the calls that the beta tool runner makes.

```bash
# Log at info level
export ANTHROPIC_LOG=info

# Log at debug level for more verbose output
export ANTHROPIC_LOG=debug
```

Start with `info` and move to `debug` if you need more. Three of Anthropic's SDKs read the variable: Python, TypeScript, and Java. The Go, Ruby, C#, and PHP SDKs ignore it, so exporting it for a service written in one of those four languages changes nothing.